**What can Claude actually do while an async tool is still running?**

*I'm new to this. I read that async tools on the Claude Messages API let my app answer a slow tool call early and send the output later. Does Claude just sit idle more politely, or does it get real work done?*

It can get real work done. During the time your slow tool is busy, Claude has three things open to it on the Messages API. It can call the other tools your application offers, it can tell the user what is going on, and it can answer the user's next message. For example, with a long build under way, a coding agent can use another of your tools and also respond when the user asks a follow-up question.